**Q: I assume that using the hookify plugin still means editing `hooks.json` by hand and writing some code. Is that right?**

No. Anthropic's hookify plugin lets you create hooks without editing complex `hooks.json` files. Each rule is a lightweight markdown file. The YAML frontmatter, which is the block between the `---` lines, defines the patterns to watch for, and the body below it is the message shown when those patterns match.

```markdown
---
name: warn-debug-code
enabled: true
event: file
pattern: console\.log\(|debugger;|print\(
action: warn
---

🐛 **Debug code detected**

Remember to remove debugging statements before committing.
```

Coding isn't required either. You describe the behavior to the `/hookify` command, and the plugin creates the rule from that description.